**Where to revoke, and why a short 503 appears**

Jonas administers his organization's Claude account. An engineer tells him the new proxy credential is installed and tested on their VM, and asks him to retire the old one. Moments after he does, a monitoring check reports 503, and the engineer wonders whether to restart the service.

Keys for Claude Code's self-hosted Agent Proxy are revoked in **Organization settings > Cloud environments**, at claude.ai/admin-settings/cloud-environments. In a planned replacement on a VM, where the new Agent Proxy key is already in place and the `API:` line of `doctor` has passed, the proxy then normally switches to the new key without a restart.

The proxy's readiness endpoint, `/readyz`, can answer 503 briefly while the switch happens. The engineer therefore repeats the `/readyz` request on the proxy's machine and checks that it settles on `200`.